**Q: Swapped the model ID to Claude Haiku 5.5 mid-thread and got a 400. I thought incompatible thinking just gets dropped?**

Unreadable thinking blocks do get dropped without an error, so check the request's `thinking` setting. Models with preserved thinking (Claude Fable 5.2 and 5.1, Mythos 5.2 and 5.1, Opus 5.6 and 5.5, Sonnet 5.6 and 5.5, and Haiku 5.5) return a 400 error for `thinking: {"type": "enabled"}`. If your previous model's requests set that, change it:

```json
"thinking": {"type": "adaptive"}
```

Omitting `thinking` gives adaptive thinking on these models too. If your requests use `"disabled"` or `"between_tools"`, confirm that the new model accepts that type before switching, since a type it doesn't accept also causes a 400 error.